Analyzing legacy codebases and extracting hidden dependencies are the two tasks that Claude Code is shown carrying out in technical demonstrations presented by Anthropic and Deloitte. Viewers can see these demonstrations in the companies' joint webinar on code modernization, which is available on demand under the name "Transform Legacy Systems into Strategic Assets: Code Modernization with AI."